A team whose Go module is named under `go.example.com` but stored on `git.example.com` needs both hosts open in a Claude Managed Agents (beta) environment with `limited` networking, because neither is on Anthropic's list of well-known module hosts. In a Python SDK config:

```python
"networking": {
    "type": "limited",
    "allowed_hosts": ["go.example.com", "git.example.com"],
}
```

Each new session also needs one command from the agent ahead of the fetch, with several hosts joined by commas if required. It turns off verification against `sum.golang.org`, which is acceptable only for a host the team trusts. The setting is `GOPRIVATE`:

```bash
go env -w GOPRIVATE=go.example.com
```